Owners of secondhand bookshops upload a shelf inventory, close the tab, and expect an email when there is something to look at. The cataloguing runs in Claude Managed Agents sessions, and the Python backend needs a signal plus the session's details.

Subscribe a Managed Agents webhook endpoint to the event type `session.status_idled` in the Console at Manage -> Webhooks. The payload is thin, holding the event type and resource IDs only, so the handler loads the session by the ID in `data.session_id`:

```python
data = event.data
match data.type:
    case "session.status_idled":
        session = client.beta.sessions.retrieve(data.session_id)
        notify_user(session)
```

`event` comes from `client.beta.webhooks.unwrap()`, which verifies the signature first. `notify_user` is the backend's own function that sends the email. The retrieve call returns the session's current state. Skip events whose `event.id` was already handled, so that a retry sends no second email.